**Q: I've built a few Claude Code plugin agents by hand. In plugin-dev's generation template, I assume `whenToUse` is a bulleted list of trigger scenarios?**

It is not a list. The AI-Assisted Agent Generation Template in the plugin-dev plugin specifies that `whenToUse`, the JSON field describing when the agent should be used, is flat prose. It opens with "Use this agent when...", names typical triggers within a sentence, and closes with a pointer to the agent body:

```
Use this agent when... Typical triggers include [scenario 1], [scenario 2], and [scenario 3]. See "When to invoke" in the agent body for worked scenarios.
```

The bulleted scenarios belong elsewhere, under the "When to invoke" heading inside the `systemPrompt` field, which becomes the body of the agent file.